`customHeadersHelper` (Claude Code v2.1.341 or later) runs your command to generate HTTP headers, and Claude Code attaches them to model requests, even the ones that don't go to your gateway. With the key set in a managed settings file or MDM policy, the headers are also sent on Claude apps gateway requests such as sign-in. Other traffic goes without them, including MCP, WebFetch, plugin marketplace and telemetry requests. A request that carries the headers doesn't follow redirects.